**Changing a decision about model training on Claude Free, Pro or Max**

Someone who agreed to let Anthropic train models on their Claude chats or coding sessions, or who declined, can revisit that decision whenever they like. Turning permission off stops use in future training, although data stays in training runs already in progress and in models already trained. On the consumer plans Free, Pro and Max, the control for this is the Model Improvement setting under Privacy Settings.